**Who gets the request first, my HTTP client or my middleware?**

*In Go I'm combining `option.WithHTTPClient()` with `option.WithMiddleware(first, second)` on one Anthropic client. Does my own HTTP client see the request before or after the middleware changes it?*

After. Each middleware has "before" code, the part ahead of its `next(req)` call, and "after" code, the part that follows it. A request arrives at the HTTP client only once every middleware has run its "before" code, and that holds for a custom HTTP client too. So `first` and then `second` can inspect or replace the request, and your HTTP client sends the result. Supplying your own client never bypasses the chain, in Go or in the other Anthropic SDKs that allow the replacement.